**Nested `.claude/output-styles/` directories in Claude Code**

`.claude/output-styles/` is the directory for project-level output styles, the Markdown files that set Claude's role, tone, and response format. Claude Code loads project styles from every such directory between the working directory and the repository root. If more than one of these nested directories defines a style with the same name, Claude Code uses the definition closest to the working directory.